A plain confirmation from the user does not call for a custom MCP app widget, since elicitation and its native form are the preferred route. Building a confirm dialog widget makes sense when the prompt requires custom styling or more context than a native form can give. That recommendation appears in `widget-templates.md`, a reference of the `mcp-server-dev` plugin's `build-mcp-app` skill, which refers readers to the `build-mcp-server` skill's `elicitation.md` file.